The head of a legal team has found a place where one company policy no longer lines up with a regulation. The policy belongs to a director in another department, and she wants to suggest fixed wording without changing that director's document herself.

The Policy Redrafter agent in the `regulatory-legal` plugin of Anthropic's Claude for Legal repository fits this case. It produces a marked-up policy redraft that closes the gap. The redraft is a proposal for the policy owner's review, not a direct edit to source documents, so the director's original stays as it was.

```
/regulatory-legal:policy-redraft
```

She runs the command, reviews the markup as the responsible attorney, and passes it to the director. Claude for Legal treats every output as a draft for attorney review and not as legal advice.